The notice "Risk detection limit reached" appears on a self-hosted Claude Managed Agents server when risk detection hits its daily spend limit. **Couldn't check any sessions** can be displayed on the page too, and a check that reaches the limit sends no email. The reset comes at 12:00 AM UTC. After it, either click **Run check** or let the daily check run. An administrator who wants to remain under the limit can select fewer agents.